**Q: Our team's issue memos are just bullet points. I'm guessing the diligence-issue-extraction skill would follow that instead of forcing its own layout?**

That guess is right. The skill, in the corporate-legal plugin of Anthropic's claude-for-legal repository, has Claude follow the finding template in the practice CLAUDE.md and match the seed memo (the house memo the format comes from) exactly. If the seed memo used bullets, findings are written as bullets. The skill gives this example template, where VDR means virtual data room, to be used exactly if the seed memo used it:

```
Issue #N: [Title]
Category: [request list category]
Severity: [level per house scheme]
Documents: [VDR path + doc name]
Finding: [what the document says and why it matters]
Recommendation: [price adjustment / indemnity / consent required / rep & warranty / walk]
```